`thinking_message_count`, inside `chat_cowork_unified_metrics.chat`, reports how many chat messages used extended thinking while members had Chat and Cowork unified turned on (Cowork's features inside claude.ai chat). It belongs to the response of List User Activity, `GET /v1/organizations/analytics/users`, available to Claude Enterprise organizations with a `read:analytics` API key. Messages that count in `chat_cowork_unified_metrics.sessions.message_count` are excluded from it, and the `sessions` object offers no thinking count of its own.